**Grouping new threads by the workflow run that created them**

To sort threads under their workflow run in Claude Managed Agents (beta), a client can stay on the primary stream. Each run thread's creation shows there, and so do its running, idle and terminated statuses. Tool calls that wait on the client are cross-posted there too, the same treatment other child threads get, and the run's own events appear as `workflow_run.*`. The grouping key is the `workflow_run_id` included in each run thread's `session.thread_created`.